**Two questions in a pull request review**

A developer at a board game publisher opens a pull request that uploads the company's rulebook style guide as a reusable package for Claude. Out of curiosity, the reviewer leaves two comments: is this feature still experimental, and what happens to the uploaded material?

The feature is Agent Skills, which package instructions, metadata and optional resources that Claude uses automatically when relevant. On the first question, Agent Skills has stable status. On the second, Agent Skills is not eligible for zero data retention (ZDR), and Skill data is retained according to standard policy. The two answers are independent: being stable does not make the feature ZDR-eligible. The developer replies with both points, noting that the style guide Skill's data falls under the standard retention policy.